**One request builder feeds both my counting call and my real call. Which of the two creates the cache entry?**

*The payload has `cache_control` blocks in it, and the count runs first.*

Caching can only come from the real call. Prompt caching on Claude Platform happens during actual message creation and nowhere else, so running the count first caches nothing. Sharing the builder is fine: the token counting endpoint lets you provide `cache_control` blocks, the markers used for prompt caching, and you don't have to remove them. It simply produces its `input_tokens` estimate without applying any caching logic. Read the result as an estimate of the request's input size, not as a sign of what has or hasn't been cached.